An infrastructure engineer at a company selling a Claude-powered recruiting tool has just created an organization for staff use. The Verification Portal said it copies zero data retention to it. To use the waiting time, he wants to work through the rest of his configuration checklist.

Some checklist items would interrupt the copy. This new internal organization is the route to Enterprise Frontier Safeguards (EFS), a beta feature on Claude Platform, and until Legacy zero data retention (Legacy ZDR) is on there, he should avoid three actions:

- Setting up EFS in the internal organization.
- Setting up a customer-managed key there.
- Turning off Anthropic Human Review.

Any one of them stops the copy. The sequence is to wait for Legacy ZDR to turn on, confirm it on the Data retention page in the Claude Console, and only then continue with EFS setup.